Why would `delivery_health.last_error` vanish from a Claude API telemetry destination response when nothing changed except the Anthropic SDK or CLI version? In upgraded versions the beta header `telemetry-destinations-2026-08-11` is no longer sent, even by calls written for the beta, so responses contain only new names such as `delivery_health.traces.last_error`. The migration path is to upgrade, adopt the new names and relocate the calls, taking them out of the `beta` methods, which still exist.